# Decision guide: can your organization have unified Claude?

The unified Claude experience puts chat and Claude Cowork in a single conversation. On Team and Enterprise plans it is available only where **Chat and Cowork unified** is turned on. Pro, Max, and Ultra plans have it on web, desktop, and mobile. For an organization, two data settings change the answer, so check them in this order.

**1. Does the organization use zero data retention (ZDR)?**
If so, stop here. The unified experience can't be enabled for organizations that use ZDR.

**2. Does it use customer-managed encryption keys (CMEK)?**
If so, the unified experience starts off and stays off until an Owner or Primary Owner turns it on. A deadline applies:

- To get it sooner, an Owner or Primary Owner turns it on.
- To accept the default, do nothing. It turns on by default on February 1, 2027.
- To keep it off, an Owner or Primary Owner selects **Keep disabled** in **Organization settings > Capabilities** before February 1, 2027.

**3. Does the CMEK organization also use a HIPAA-ready configuration or ZDR?**
Then the February 1, 2027 date doesn't apply to it. Organizations that have enabled HIPAA should read [Unified Claude coverage for HIPAA customers](https://support.claude.com/en/articles/17318731-unified-claude-coverage-for-hipaa-customers).

**If you are a member and not an Owner**
On a Team or Enterprise plan, put the question to an Owner: is **Chat and Cowork unified** turned on for me?